Recordings, voicemails, call logs and AI call summaries from Zoom Phone sub accounts share one classic scope. Retrieval APIs such as Download a phone recording, Get recording by call ID, Download a phone voicemail, Get account voicemails, Get user's call logs and Get User AI Call Summary Detail belong to it, and so do the deletion APIs Delete a call recording, Delete a voicemail and Delete a user's call history. The Zoom plugin reference in Anthropic's knowledge-work-plugins repository names that OAuth scope as `phone:master`.